**Why to delete, not archive, the old MCP credential**

Archiving a vault credential in self-hosted Claude Managed Agents may leave its secret stored. So when an agent moves from a secret you supplied to tokens your server obtains for it, the old credential should be deleted. The secret itself should also be revoked by its issuer, after everything has stopped using it. This cleanup applies whenever a `wag` credential for workload authorization grants (beta) replaces another credential.